A backend engineer transfers to a new team on a Monday. By lunch she has noticed that a Claude bot is posting in the team's incident channel. Someone else configured it months ago, and she wants to know how to work with it without studying the whole repository.

The document written for her is `ONBOARD.md` in Anthropic's oncall-kit GitHub repository, `anthropics/oncall-kit`. It is a single page addressed to the engineer who joined a channel with a Claude on-call agent but did not set that agent up. Everything the page describes works from the channel itself, so she never needs to open the repository unless she wants to. She can read diagnoses, push back on them, list scheduled jobs and ask questions by writing to `@Claude` in the channel.